# Moving Claude Code from Claude Console to Claude Enterprise

Many teams first reach Claude Code through Claude Console, the API-based route. It gets developers working quickly, but governance stays with each individual machine. Claude Enterprise runs the same Claude Code that developers already use and places it behind organization-wide controls. Identity and access are centralized through the company's existing identity provider (IdP). Server-managed settings enforce tool, file and MCP (Model Context Protocol) policies on every client, with no mobile device management (MDM) system required. Spend caps cascade from the organization down to individual users.

The move also widens where Claude Code can be used. Claude Code on the web, on mobile, and in Slack (where it is called Claude Tag) comes with Claude Enterprise, as does Code Review, and none of these are available on Console. Enterprise adds custom data retention controls as well. Because Claude Enterprise is sold through AWS Marketplace, a company that already buys through that channel can run procurement there.

The migration itself is small. Session history for CLI sessions is stored locally, so users have no history to transfer. The organization provisions a Claude Enterprise account for each user, and each developer who is authenticated against the Console organization re-authenticates by switching the login method to the Claude Enterprise organization.

Migrating does not force anyone out of Console. One person can be a member of a Console organization and a Claude Enterprise organization at the same time. When some users still need Console API access afterward, the identity team leaves their IdP group mapped to the Console organization.